An API version accompanies every request to the Claude API. In the Anthropic TypeScript SDK (`@anthropic-ai/sdk`), it is tied to the SDK's major version: requests use whichever API version was current when that major version was released. Adopting a newer API version therefore means upgrading the SDK to a new major version. For example, SDK 1.0.0 is the first release that sends requests under API version `2026-10-21`.